**`CLAUDE_CODE_REMOTE_SESSION_ID` and its prefix**

`CLAUDE_CODE_REMOTE_SESSION_ID` carries the session's ID inside a Claude Code self-hosted session (public beta, Team and Enterprise plans), exported in `cse_...` form. The CLI command that dispatched the session prints the same ID in `session_...` form; only the prefix differs. The Stop hook that captures replies for end-to-end tests rewrites the prefix before naming its reply file:

```sh
sid=$(printf '%s' "${CLAUDE_CODE_REMOTE_SESSION_ID:-}" | sed 's/^cse_/session_/')
```

The file is then `$E2E_REPLY_DIR/$sid.txt`.